Viewers press the microphone button on a TV remote, ask a streaming service for "something funny but short", and stare at an unchanged screen. Many press the button again before Claude's answer shows up.

The problem is silence before the first visible output, and a Claude API application has several ways to fill it. It can stream the response so text appears as it is written. It can use the thinking display. It can show a status line such as "Looking through comedies", or play a spoken holding phrase through the TV's speakers.

These levers change how long the wait feels more than how long it is, so they are described that way and not as a cut in total time. A display setting can also delay the first text, so the developer times the first visible words with and without it in the same run.